**How many tokens did context editing clear? (Claude API beta, C#)**

The count of tokens cleared by a context edit is not found among the content blocks of a beta response. The Anthropic C# SDK reports it per edit as `ClearedInputTokens`, on the items of a list called `AppliedEdits`. That list is reached through a separate field of the `BetaMessage`, named `ContextManagement`, which is nullable and needs a null check before the loop runs.

```csharp
BetaMessage resp = await client.Beta.Messages.Create(betaParams);

if (resp.ContextManagement is { } ctx)
{
    foreach (var edit in ctx.AppliedEdits)
        Console.WriteLine(edit.ClearedInputTokens);
}
```